**`betaZodTool` or `betaTool()` for a new tool: is it only a matter of which schema syntax I like?**

It also decides who validates the input. In the beta tool runner of the Claude TypeScript SDK (`client.beta.messages.toolRunner`), a `betaZodTool` input is checked against its Zod schema first, and `run` is never called on input that fails. A `betaTool()` tool, defined with JSON Schema, gets no runtime validation, so its `run` function has to check the input itself. With Zod the check comes from the definition:

```typescript
import { betaZodTool } from "@anthropic-ai/sdk/helpers/beta/zod";
import { z } from "zod";

const getWeather = betaZodTool({
  name: "get_weather",
  description: "Get current weather for a location",
  inputSchema: z.object({ location: z.string() }),
  run: async ({ location }) => `72°F and sunny in ${location}`,
});
```

Neither helper replaces checking each turn's `stop_reason`, since a truncated input can still pass a schema.